"Where do I configure the public key?" asks a developer at a meal-delivery marketplace who is setting up `axt-verify`, Anthropic's open-source checker for the Access Transparency transparency log (beta) on Claude Platform. She had planned a startup step to download whatever key the API offers and trust it.

That step is unnecessary. Every `axt-verify` release has one or more log signing keys built in, taken from Anthropic's published key fingerprints. The binary therefore never asks the API which key to trust when it checks a checkpoint, the signed statement that commits to every log entry so far.

The design adds one maintenance task to her calendar. When Anthropic rotates a signing key, she upgrades to the release that carries the new key on the switch date, using the same install line as before:

```bash
go install github.com/anthropics/axt-verify/cmd/axt-verify@latest
```